**What goes in `config` when I create a self-hosted environment in Claude Managed Agents?**

*I'm moving an agent's environment to `self_hosted`. Do I carry over my package list and network rules into the environment config?*

Leave them out. In Claude Managed Agents (beta, `anthropic-beta: managed-agents-2026-04-01`), an environment whose type is `self_hosted` takes a `config` with a single field:

```json
{"type": "self_hosted"}
```

That object is the whole config. The `networking` setting and the `packages` setting don't apply to self-hosted environments, so neither one belongs in the request that you send to `POST /v1/environments`. If your existing definition has those two blocks, drop them when you write the self-hosted version and keep only the type.